An analytics engineer named Oren wants one bundle of agent instructions for everything his team does with its database: running queries, laying out the results as tables, and administering the database itself. He is unsure whether that is one bundle or several.

For Agent Skills, which are instructions in a `SKILL.md` file that an agent loads on activation, deciding what a skill should cover is like deciding what a function should do. The skill should encapsulate a coherent unit of work that composes well with other skills. Querying a database and formatting the results may be one such unit. A skill that also covers database administration is probably trying to do too much. Oren can keep querying and formatting together and leave administration out of that skill, as he would keep an unrelated job out of a function.